**The `thinking-binding-controls-2026-08-01` beta header**

`thinking-binding-controls-2026-08-01` is a value for the `anthropic-beta` header, with two uses during a Claude Fable 5.2 migration:

```text
anthropic-beta: thinking-binding-controls-2026-08-01
```

First, it is required for setting `thinking.block_binding.prefix_mismatch_behavior` to `"drop_block"`, which drops thinking blocks invalidated by a mid-conversation edit instead of returning a 400 error. Second, when a conversation switches to a model that can't read some thinking blocks, it makes `input_transformations` list every dropped block with `reason: "model_binding_mismatch"`.